**I'm building my first chatbot on the Anthropic API and I'd love it to keep track of what the user said a few turns back. Is there something on Anthropic's side that does the remembering for me, or is that my job?**

It is your job. Requests to the Anthropic API are independent of one another, and neither the API nor Claude stores the messages you send. For a multi-turn conversation, meaning several back-and-forth exchanges in which Claude uses context from earlier messages, you handle the conversation state in your own code. In practice the state is a list of every user message and every reply from Claude so far. Your chatbot adds to that list after each turn and sends the complete list with each new request.